**Prompt caching and time to first token**

Prompt caching on the Claude API stores content the model has already seen so that later calls don't need to reprocess it. That makes it a lever for cutting time to first token (TTFT), the wait before any response from the model appears. It suits agents that resend the same tools, system prompt and conversation history on every call. The TTFT savings grow with the size of the repeated prefix and the number of calls that reuse it.